**Q: I ran `/ship` in Claude Code on my gitlab.com project and it printed instructions about making a token. Claude is still reviewing. Do I cancel and start over?**

No need to cancel. Open another terminal and follow the printed steps to create and save the token there. On GitLab, create a personal access token with the `api` scope. Let Claude's review finish, and then type the same `/ship` command again.

The same procedure applies on bitbucket.org and Azure DevOps when `/ship` prints token steps, although the `api` scope detail is specific to GitLab. On any of these three hosts, you might see a sign-in dialog instead of printed steps. In that case, follow the steps in the dialog.